Every voicemail left at a veterinary clinic must end up as an appointment request, so the developer's code leaves Claude Opus 5 no option but to call the booking tool. After the swap to Claude Fable 5.2, each call returns a 400 error.

This is forced tool choice, meaning `tool_choice` set to `any` or `tool`. Claude Opus 5 accepts both values, and Claude Fable 5.2 rejects both. There are two replacements. One is `tool_choice` set to `auto`, combined with an explicit instruction to call the booking tool and `strict: true` on the tool. The other is JSON outputs.

One exception applies. If the organization uses customer-managed encryption keys, Claude Fable 5.2 offers neither strict tool use nor JSON outputs. In that case the developer keeps `auto` and the instruction, and validates the tool input in the clinic's own code.